With a grant proposal due Friday, a nonprofit director uses up her Claude Pro weekly limit on Wednesday. Waiting for the reset would mean missing the deadline.

Usage credits solve this on the Pro, Max, and Ultra plans. When they are enabled and an included limit is fully used, whether a five-hour session limit or one of the weekly limits, requests switch to pay-as-you-go pricing at standard API rates and keep working. She turns on the Usage credits toggle in Settings > Usage, sets a monthly spend limit with "Adjust limit," and purchases a balance with "Buy usage credits." Two things end this extra usage: reaching the monthly spend limit, or running out of balance while auto-reload is off. Auto-reload is the setting that buys more credits when the balance drops below a chosen threshold.